Reconstructing afterward how a reply streamed in, fragment by fragment, is not possible from the stored history of a Claude Managed Agents (beta) session. The server never persists preview events, so they are absent from the session's event history at `GET /v1/sessions/{session_id}/events` and from the history of every session thread. They can be seen only on an open stream connection that opted in to event deltas. The two event types in question are `event_start` and `event_delta`.